The manager of a small yoga studio wants to try Claude on the studio's Orla books for a few weeks. He has two practical worries: that the experiment will use up part of his plan's allowance, and that backing out later will be a chore.

Orla's terms for its Claude connector settle both. A connection between Orla and Claude takes no agent seat in the user's Orla plan, so his trial leaves the plan's agent seats as they were. Ending it is done on Orla's side: the connection can be revoked at any moment from the Agents screen in Orla. If the manager decides after a few days that he has seen enough, he opens the Agents screen in Orla and revokes the connection there.